Marisol has just taken over responsibility for her agency's Claude deployment. Three bureaus already use it, a fourth wants in, and her predecessor left only a spreadsheet listing the groups. She wants one place that shows what exists and lets her set up the newcomers.

In Claude for Government, that place is the Organizations page. It is meant for tenant administrators, the people who create and oversee the organizations within their agency's deployment. An organization is a workspace with its own users, seats, spend caps and product settings. From the Organizations page, Marisol can see every organization in the tenant, open any organization's admin view by clicking its name, add an organization for the fourth bureau and get it ready for people, and copy user email addresses when she needs to write to everyone.